# Worked example: releasing the Claude Agent SDK for Python with a newer bundled CLI

A maintainer of anthropics/claude-agent-sdk-python wants to publish package version `0.1.5` carrying Claude Code CLI `2.0.0`. No SDK code has changed. Such a release is possible because the release workflow keeps track of two versions independently: the package's own and that of the CLI bundled inside it. An updated CLI can therefore ship in a new package version without code changes.

**Starting the run.** Publishing to PyPI, the Python Package Index, goes through the GitHub Actions workflow defined in `.github/workflows/publish.yml`. The maintainer opens the Actions tab and triggers that workflow by hand.

**Filling in the inputs.** Two values are requested:

| Input | Meaning | Value in this example |
|---|---|---|
| `version` | The package version to publish | `0.1.5` |
| `claude_code_version` | The Claude Code CLI version to bundle | `2.0.0` |

The second input also accepts `latest` in place of a version number.

**Reading the result.** Besides publishing, the workflow creates a release branch with the version updates and opens a pull request (PR) against main. The maintainer expects four changes in that PR:

- `pyproject.toml` has the updated package version.
- `src/claude_agent_sdk/_version.py` is updated as well.
- `src/claude_agent_sdk/_cli_version.py` records the bundled CLI version.
- `CHANGELOG.md` gains an auto-generated entry.

**Finishing.** One manual step remains. The maintainer reviews the release PR and merges it, which is what brings the new version information into main.